A university's lab-equipment booking system imports dozens of Claude SDK classes, and its maintainer wants a list of places to search before adopting Java SDK v3 (Claude API version 2026-10-21), in which single-member enums disappear.

The search can be narrow. Nearly all removed enums are the `type` of a beta class under `com.anthropic.models.beta`, in these packages: `agents`, `deploymentruns`, `deployments`, `dreams`, `environments`, `memorystores`, `sessions`, `userprofiles` and `vaults`. A typical one is the nested class `BetaManagedAgentsTextBlock.Type`, whose only member was `TEXT`. These required fields are now a `JsonValue` that the builder fills in, which is how `TextBlockParam` already behaved.

Not every match should be edited. An optional field, such as the `type` of `BetaManagedAgentsBashToolConfigParams`, still uses its enum in v3. "Nearly all" also leaves room for a few affected fields outside that pattern.